`Agent(web-fetch)` as a deny rule turns off `web-fetch`, Claude Code's built-in subagent for reading web pages. Add it to a settings file, or to managed settings to cover your organization:

```json
{
  "permissions": {
    "deny": ["Agent(web-fetch)"]
  }
}
```

To confirm, start a new session, ask Claude to fetch a page, and check that signs of the subagent, such as an **Agent** row in VS Code, don't appear. If your organization sets `allowManagedPermissionRulesOnly`, Claude Code ignores the rule in your own settings files, so ask your administrator to add it to managed settings.